A managing editor has used checking tools that raise questions and then leave all the digging to her. She asks whether an assistant ever goes back and answers one of its own questions.

Anthropic recorded one such case in its August 28, 2026 post "How Anthropic employees use Claude Tag." Claude Tag, which brings Claude into chat tools like Slack, was giving a newsletter its first look in Anthropic's marketing legal review channel. It flagged three key items. Just minutes later, and unprompted, it resolved one of them after finding the information it needed in internal documents.

In that channel Claude Tag has access to the company Slack, an internal knowledge index and the public web. The episode was a single example, and it led product counsel Molly Villagra to ask Claude Tag to make such verification its default.